**Is prompt caching useful for chatbots, coding tools and agents?**

*We have three Claude API projects: a support chat, an editor plugin and a tool-calling agent. Which would gain from prompt caching?*

All three are good fits for prompt caching, which reuses an already processed prompt prefix.

- **Support chat:** conversational agents see lower cost and latency over extended conversations, particularly when they carry long instructions or uploaded documents.
- **Editor plugin:** coding assistants can improve auto-complete and code base Q&A by keeping relevant sections of the code base, or a summarized version of it, in the prompt.
- **Agent:** workflows with multiple tool calls and iterative code changes benefit because each step typically takes a new API call.

In the Messages API you opt in with `cache_control`. In Managed Agents, caching is always on.